**Operator-only authentication: the effect of switching it off**

Operator-only authentication is a setting in Claude Platform OAuth linked billing (beta). With it turned off, nothing but a customer's own access token can bill that customer. A Claude API request from your service account alone then gets `403 user_profile_not_billable`, and the customer's **Linked** status doesn't prevent that. Recover according to what you hold:

* A valid access token for the customer: send the request with it.
* An expired access token: refresh the OAuth tokens, then send.
* No refresh token, or a refresh that returns `invalid_grant`: link the customer again.